A change proposed by the merchant agent in anthropics/commerce-agents is staged first, and how it gets applied depends on how the Agent SDK console was started. In a single-turn `--once` run nothing can be asked, so staged changes stay staged. With `--no-host-approval`, which sets `require_host_approval=False`, typing an approval in the chat applies the change. Otherwise, in interactive mode, a `y/N` question follows each turn for every staged change, and `apply_change` works only on those approved there. In that mode the `merchant_agent_sdk` console is serving as the approval host.